An administrator writing an IAM policy for Claude Platform on AWS may need to let a caller read compliance activities. That became possible on June 9, 2026, when the Compliance API's Activity Feed, `GET /v1/compliance/activities`, arrived on Claude Platform on AWS. The IAM action to grant for this endpoint is `ListComplianceActivities`.